`MessageParam::user` creates the user turn of a conversation in the Rust SDK, the `anthropic` crate. In a request to Claude in Amazon Bedrock on `bedrock-mantle`, that turn goes into `MessageCreateParams::new` between the model ID and the token limit. The client comes from `bedrock_mantle::ClientBuilder::from_env()` with a region, and `message.text()` yields the reply, here from Claude Opus 5.5.

```rust
use anthropic::{
    platforms::bedrock_mantle,
    types::messages::{MessageCreateParams, MessageParam},
};

let client = bedrock_mantle::ClientBuilder::from_env()
    .region("us-east-1")
    .build()?;

let question = MessageParam::user("Hello, Claude");
let params = MessageCreateParams::new("anthropic.claude-opus-5-5", [question], 1024);
let message = client.messages().create(params).await?;
println!("{}", message.text());
```